# Code review: a shell script that denies and blocks a connector

The script under review calls the Deny Connector Request endpoint of the Claude API's Connectors API, a beta for Claude Enterprise organizations only (unavailable to Claude Console organizations and those with HIPAA readiness enabled). It should deny every member waiting on a directory connector and block new requests for it.

```bash
status=$(curl -s -o out.json -w '%{http_code}' \
    https://api.anthropic.com/v1/organizations/connector_requests/$DIRECTORY_CONNECTOR_ID/deny \
    -X POST \
    -H 'anthropic-version: 2026-10-21' \
    -H 'anthropic-beta: ce-connectors-2026-09-16' \
    -H "Authorization: Bearer $ANTHROPIC_API_KEY" \
    -H 'content-type: application/json' \
    -d '{"block": true}')
if [ "$status" = "503" ]; then echo "nothing changed"; exit 1; fi
```

**What is correct.** The URL, the `POST` method, and the version, beta and bearer headers are right for this endpoint.

**State the key requirement.** Add a comment that `ANTHROPIC_API_KEY` must hold an Admin API key with the `write:connector_requests` scope, since that is the credential this endpoint accepts.

**The 503 message is wrong.** "Nothing changed" assumes an all-or-nothing operation. The denial actually runs as separate steps that each take effect, so a `503` can leave it half done, and members already denied stay denied. When `error.details.error_code` is `block_not_recorded`, the denials went through and the block is what is missing.

**Retry instead of exiting.** Repeating the call finishes it in both cases. The author need not fear that a Connector Request now in the `denied` state will reject the second attempt. The endpoint accepts the call as a retry in that state, and because this body has `block` set to `true`, the retry sets the block if none is set yet.